Naming the wrong place was enough to fail a question in the Claude Cookbook's July 2, 2024 guide to retrieval augmented generation (RAG). Asked where to view rate limits, Claude 3 Haiku pointed to the "Plans and Billing section", but the reference answer gave the "Rate Limits tab". The two locations differ, which counted as a direct contradiction. Answers that agreed with the reference but omitted one of its critical points were failed as well. Those rulings came from the evaluation's judge, Claude 3.5 Sonnet, which recorded them as `<is_correct>false</is_correct>` in the guide's recorded run.